**Q: Which skills ship with the Vanta plugin for Claude?**

Two specialized skills to start: List Tests and Fix Test. They cover the two halves of dealing with failing compliance tests in Vanta's security and compliance platform. List Tests is for triage, prioritizing failures by framework, cloud provider, or status so you know what to handle first. Fix Test is for remediation: it writes targeted infrastructure-as-code (IaC) changes against your local code, then opens a pull request once you are ready. The Vanta plugin's listing in the Claude plugin marketplace describes these two as the skills it includes "to start."